**A colleague told me Claude Managed Agents can't be used on any partner-operated cloud. Was he right?**

Almost. Claude Managed Agents is unavailable on partner-operated cloud platforms with one exception, Amazon Bedrock. If you run sessions there, your bill comes from AWS, and the Managed Agents rates that Anthropic publishes, including $0.08 USD per session-hour of runtime, are not the ones you pay. Don't use Anthropic's figures to forecast Bedrock spend.

Keep Amazon Bedrock apart from Claude Platform on AWS, which handles billing differently: on Claude Platform on AWS, session token and runtime charges convert to Claude Consumption Units at the standard rate.